# Skills in Claude Managed Agents

A skill in Claude Managed Agents is a reusable resource, stored as files, that carries expertise for a particular domain: workflows, context and best practices. Giving an agent skills makes a specialist out of a general-purpose agent. The application does not have to invoke a skill for each request. Whatever kind of skill it is, the agent draws on it automatically once the skill is relevant to the task in front of it.

Two routes bring skills to an agent. The first is the agent's `skills` array (spelled `Skills` in the C# and Go SDKs), which is filled in when the agent is created. The second is a GitHub repository mounted on the session, from which skills are loaded. Amazon Bedrock works differently: agents there get their skills from folders, with neither the Skills API nor a GitHub repository involved.

Skills attached through the array are of two types. Anthropic's pre-built skills handle common document work:

* `pptx` for PowerPoint
* `xlsx` for Excel
* `docx` for Word
* `pdf` for PDF

Every workspace already has these four, so nothing needs uploading. Custom skills are the other type: you write them yourself and upload them to your workspace.

Managed Agents skills are a beta feature under the beta header `managed-agents-2026-04-01`. The beta covers four platforms: the Claude API, Amazon Bedrock, Claude Platform on AWS, and Claude Models on Google Cloud (Anthropic managed).